# Admin Note: Settings That Let Claude Artifacts Leave the Organization

On Claude Team and Enterprise plans, an owner controls whether users can share artifacts beyond the organization. Three settings matter.

**External sharing** governs links. Members choose among "Only people invited," "Anyone at [your organization's name]," and "Anyone with the link," and they see "Only you" until someone is added. The third choice is available only when External sharing is on or an Owner has allowed that particular artifact; otherwise it's grayed out, and the member should ask an Owner or Primary Owner. On Team plans, External sharing starts off unless the Team came from an in-place upgrade of a Pro, Max or Ultra account.

**Email invitations outside your organization**, found in Organization settings > Artifacts, governs email invitations (beta) to outside people. Its default is on for Team and off for Enterprise.

**Email invitations within your parent organization** is the narrower alternative for Enterprise. It applies when a company has several organizations under one parent organization. With it on, users can invite colleagues in those other organizations (beta), even while the broader invitation setting is off. Inviters must type the colleague's full work address at a domain the company has verified, since these colleagues aren't suggested during typing. When this is the only setting that allows invitations, the Invite option reads "Within your parent organization," and any other address is refused.

A HIPAA-ready configuration closes all three routes. Owners and Primary Owners in such an organization can't turn on "Anyone with the link" or either invitation setting.